Ninety seconds into porting a mobile app's test suite, the chat panel of an in-house coding agent still shows nothing, although Claude Fable 5.2 is calling tools the whole time. The developer wants the harness, meaning the code that runs the tool loop, to notice these gaps and react.

The approach on Claude Platform is a counter. After each tool-calling step, check whether the user got anything to read: either a `text` block or a `thinking` block that contains text. If neither appeared, add one to a count of consecutive silent steps, and send the model a reminder once several have passed in a row.

Set `thinking.display` to `"updates"` (beta, `thinking-display-updates-2026-08-18` header) or `"summarized"` while counting. Under `"omitted"`, the default, every `thinking` block is empty, so the check can't see the model's updates. The technique also depends on the platform supporting mid-conversation system messages.